Finding issues in deal documents and pulling data points out of them are two separate jobs in the corporate-legal plugin, which is part of Anthropic's claude-for-legal repository on GitHub. Spotting problems belongs to the `diligence-issue-extraction` skill. Filling a grid with consistent answers across many documents, such as each contract's counterparty, effective date and change-of-control terms, belongs to the `tabular-review` skill.